No manual header is needed when Anthropic SDK code works with vaults, deployments or deployment runs in the Claude Managed Agents beta, and the same holds for agents, environments and sessions. The SDK attaches `managed-agents-2026-04-01` itself on `client.beta.{agents,environments,sessions,vaults,deployments,deployment_runs}.*`. That automatic behavior does not reach `client.beta.files`, where listing by `scope_id` needs the header passed by hand, and memory store calls receive a different header, `agent-memory-2026-07-22`.